During testing, Rafael types "What repositories do I have?" into his new chat app. His backend forwards the bare question to Claude, and he realizes that the request never mentioned any of the GitHub tools he had connected.

The order of steps in an MCP application fixes this. An MCP server provides tools, and the MCP client inside Rafael's server is the bridge to it. When a user submits a question:

1. His server asks the MCP client for the tool list.
2. The client sends a ListToolsRequest to the MCP server.
3. The MCP server answers with a ListToolsResult containing all available tools.
4. His server makes the initial Claude request with the user's question plus those tools.

Claude can then analyze the tools and decide whether to call one.